# Briefing: Bring Your Own Storage for Zoom Video SDK recordings

**What it is.** BYOS stands for Bring Your Own Storage. It is a feature of the Zoom Video SDK under which Zoom saves cloud recordings straight into an Amazon S3 bucket that belongs to the customer, with no downloading required. The details here come from the `build-zoom-video-sdk-app` skill in the partner-built Zoom plugin of anthropics/knowledge-work-plugins.

**What it requires.** The customer needs an AWS S3 bucket and a Video SDK account that has the Cloud Recording add-on. Universal Credit includes that add-on.

**How access is granted.** There are two authentication options. An AWS Access Key is the simpler one to set up. Cross Account Access relies on IAM role assumption and is the more secure one.

**Where it is configured.** The setting is found at Developer Portal → Account Settings → General → Communications Content Storage Location.

**Where recordings land.** The S3 path begins with the bucket name, continues through date placeholders for year, month and day, and then includes a GUID:

```
Buckets/{bucketName}/cmr/byos/{YYYY}/{MM}/{DD}/{GUID}/cmr_byos/
```

**Benefits the skill lists.** Download bandwidth costs are zero. Storage happens directly during recording. Setup is done through configuration alone, so the developer writes no webhook code and no download code.